Workspace spend limits and workspace rate limits, which Claude API organizations use to cap individual workspaces, have platform restrictions. Spend limits are not available for the default workspace on Claude Models on Google Cloud (Anthropic managed) or on Claude Platform on AWS. Per-workspace rate limit configuration is not available on Claude Platform on AWS.